**Plugins and skills in Claude Tag**

Plugins and skills in Claude Tag are instructions that teach Claude how to use a tool or follow a process while it works in Slack. A plugin is a package holding one or more skills. They can be set in four places: the **Skills and plugins** tab under **Claude's access**, a bundle, a skills repository, or a channel's Configure page.